# Five mistaken assumptions about starting with Claude Managed Agents

Claude Managed Agents is a beta feature for running autonomous agents. Newcomers often arrive with the following beliefs, each of which needs correcting.

**"Every session has to run on Anthropic's machines."** A session is a running instance of an agent, and it has two possible homes: a cloud sandbox managed by Anthropic, or a self-hosted sandbox on infrastructure that you operate. You make the choice in the environment, the configuration that says where sessions run.

**"Transcripts vanish when the task ends."** Sessions are stateful resources, and their transcripts remain until you delete them. Managed Agents is not eligible for zero data retention (ZDR). The single exception is self-hosted Managed Agents under Legacy ZDR.

**"`ant auth login` is the right sign-in everywhere."** Signing in through `ant`, the command-line tool, is the recommendation for local development. Code that runs in CI, or on a server with an identity provider, should use Workload Identity Federation instead.

**"An API key makes the CLI unnecessary."** A Claude API key settles authentication, but it puts no program on your machine. To run the CLI versions of Anthropic's getting-started examples, you must install `ant` even when a key is your credential.

**"The getting-started examples apply unchanged on any cloud."** They target the Claude API. Developers on Claude Platform on AWS, or on Claude Models on Google Cloud (Anthropic managed), follow the setup steps of their own platform in place of the Claude API ones, and then adapt the examples.